The `capabilities` field on a Models API model object describes which features a Claude model supports. In the Anthropic Python SDK its value is either a typed object or `None`. Code therefore works in two steps: it first confirms that `capabilities` is present, then follows the path to the feature it cares about and reads `.supported` at the leaf. An assignment expression handles the first step compactly:

```python
m = client.models.retrieve("claude-opus-4-8")
if caps := m.capabilities:
    caps.image_input.supported   # vision
```